A scroll rail that first appears a few pixels off flush can be the result of `scroll-snap-type`. The recommended fix for a carousel widget in an MCP app is to drop that property and set `scrollLeft = 0` once the cards have rendered. Arrow buttons (nav chevrons) can go as well, since users already know how to scroll. Both points appear under "Skip nav chevrons" among the carousel patterns that the widget-templates reference of the `build-mcp-app` skill, in the mcp-server-dev plugin of anthropics/claude-plugins-official, reports as having tested well.